**Older API versions and custom parameter values**

A Claude API version earlier than `2026-10-21` predates the removal of `temperature`, `top_p` and `top_k`, yet it offers no workaround for newer models. On Claude 4.7 and later models and on Claude Mythos Preview, setting any of those request parameters to a non-default value returns a 400 error even on the older version. For these models, then, a custom value fails on both sides of the version change. Anthropic's recommendation is to omit the parameters and guide behavior through prompting.